A network administrator at a shipping company runs an internal server whose certificate comes from the company's private certificate authority (CA). The machines' system certificate store holds cross-certificates that certify each other in a loop, and the private CA needs one of them. On the developers' laptops, Claude Code leaves that certificate out.

Claude Code drops system store cross-certificates that certify each other in a loop. For a server whose private CA depends on one of them, the environment variable `CLAUDE_CODE_DISABLE_LOOPED_CROSS_CERT_DROP` stops the dropping. The administrator has each developer set it to `1` before launching, here in Windows PowerShell:

```powershell
$env:CLAUDE_CODE_DISABLE_LOOPED_CROSS_CERT_DROP = "1"
claude
```

The variable requires Claude Code v2.1.316 or later, so the administrator checks the laptops' versions first.